The function wrapper that programmatic tool calling gives each tool has a fixed shape. On the Claude API, a tool that allows a code execution caller (version `code_execution_20260120` or later) shows up in Claude's Python as a function whose only parameter is a dict of arguments. Its return value is a string holding the text of the `tool_result` that the developer sent. No parsing happens automatically, so Claude's code converts the string when it needs structured data:

```python
rows = json.loads(await query_database({"sql": "<sql>"}))
```